**The tool runner's fixed text for skipped computer calls**

The tool runner in the Claude Python and TypeScript SDKs skips a turn's later computer calls once one computer call in that turn has failed. With the beta computer toolset, it answers each skipped call with this text:

```text
Not executed: an earlier computer action in this turn failed.
```

If you write the agent loop yourself, reply to the skipped computer calls with the identical string. Skipped browser calls are answered with a different text.